The Yelp plugin is an entry in the Claude marketplace, found at claude.com/marketplace/plugins/yelp, where an "Add to Claude" link is offered. Its listing sums it up in one line: "Discover and connect with local services, restaurants, and nearby businesses". Once added to Claude, the plugin is meant for finding local service professionals, restaurants and other nearby businesses, and for connecting with them.